# Troubleshooting: the authorization server refuses a workload authorization grant

**Applies to:** workload authorization grants (WAG) in Claude Managed Agents, in beta on the Claude API. With WAG, Anthropic signs a grant identifying the agent and trades it for an access token to an MCP server.

**Symptom:** while connecting to the server, the session emits a `session.error` event of type `mcp_authentication_failed_error`, which signals a refused grant or token.

**Check the registration.** The issuer is the URL that identifies your organization in grants. The MCP server's authorization server needs it in full, and your agents must have access there. Look in the server's documentation or admin settings, because the location differs between servers.

**Check the IDs.** If the server asks for agent IDs, list every agent that calls it in a multiagent session. An inline agent uses the identity of the session's agent. If it asks for a workspace ID, supply the workspace where the sessions run, which covers all current and future agents there.

**Check `scope`.** This optional field lists OAuth scopes separated by spaces. When it is absent, the authorization server falls back to its default scope or refuses. It can go missing unnoticed, since some `ant` CLI releases silently drop `scope` sent through standard input. Use the `--auth` flag:

```bash
ant beta:vaults:credentials create \
  --vault-id vlt_011CZkZDLs7fYzm1hXNPeRjv \
  --display-name Tickets \
  --auth '{type: wag, mcp_server_url: "https://mcp.example.com/mcp", scope: "tickets:read"}'
```

**Check `aud_tenant`.** Some servers require the identifier of your account on the authorization server, for example `acme-prod`, typically when you hold several accounts on one server.

Neither `scope` nor `aud_tenant` can be edited, so correcting one means replacing the credential.